**Q: I've just started with the private-equity plugin from anthropics/financial-services, and a colleague told me the `/source` command looks at the CRM before it writes any emails to founders. Have I got that right? What's the order of things?**

Your colleague is right about the order. The `/source` slash command in the private-equity plugin of Anthropic's anthropics/financial-services repository tells Claude to load the `deal-sourcing` skill and then run a sourcing pipeline with three steps:

1. Discover target companies.
2. Check the CRM for existing relationships.
3. Draft personalized founder outreach emails.

The CRM check is listed second, after discovery and ahead of the emails. The instruction for the last step is to draft the emails, and the repository's README says that every output is staged for human sign-off.